"Is our bucket still connected?" a colleague asks the developer of a museum audio-guide generator built on Claude. The developer keeps a spreadsheet of buckets with hand-typed notes, and the last note is weeks old.

The Claude Console already reports this for customer-owned storage used with Enterprise Frontier Safeguards (EFS), which is in beta. To see it:

1. Open the Data retention page in the Claude Console at platform.claude.com/data-controls/retention.
2. Make sure **Organization** is selected at the top of the page.
3. Look under **Storage destinations**, where each bucket appears with its status.

A bucket shows one of six statuses: **Needs setup**, **Ready**, **Active**, **Failed last check**, **Draining** or **Deleting**. The status has a limit: when Anthropic's daily check is inconclusive, it stays unchanged even if the bucket has stopped working.